The agentic loop is what an application has to drive for client-executed tools on the Claude API. It applies to user-defined tools and to Anthropic-schema tools such as `bash` and `text_editor`. The reason is that Claude cannot run the application's code. Each tool call therefore becomes a round trip in which Claude asks for an operation, the application executes it, the application reports back, and Claude continues.